Her script applies the bucket setup and fires the activation call seconds later. The engineer, who works on a language school's lesson-planning assistant, is fixing a failed check on a Google Cloud Storage bucket and has left no pause between the two steps.

A pause is required. In the Claude Admin API, the activate request for External Storage (customer-owned storage under Enterprise Frontier Safeguards, in beta) reports a failed check as a 400 error whose `error.details.error_code` is `storage_verification_failed`. For Google Cloud Storage, she reads each `message` in `error.details.failed_checks` and does what it says. Whenever the fix involves applying the setup again, she waits 10 minutes and only then resends the request.

There is one exception to resending. If a `message` tells her to create new External Storage, she activates the new one instead of the original.